Three founders share an office. One builds a platform that runs agents, one runs an MCP server that agents take actions in, and one sells an identity product. Over lunch they ask which of them could take part in giving each agent its own verifiable credential.

All three can. Workload Authorization Grant (WAG) is an open standard built on OAuth, so any agent platform, MCP server or identity provider can adopt it, and each has a distinct role. Agent platforms issue WAGs, the short-lived credentials that belong to a single agent. MCP servers accept WAGs, so every request is tied to a specific agent. Identity providers sit between agents and MCP servers, which lets a server trust a company's identity provider rather than every agent platform separately. Anthropic introduced support for WAG on December 8, 2026.